**Onboarding note for a new engineer: where an agent with Claude's memory tool can run**

Welcome to the team. You will see several platform names in our tickets, so here is how they relate to the memory tool, the feature that lets Claude keep notes in files under `/memories` and read them back in later conversations while our application does the actual file work.

Seven platforms offer the tool, and the support is the same on every one of them: the Messages API, status Available, all models. Grouping them by vendor makes the list easier to remember.

*First party, one entry.* The Claude API.

*AWS, three entries.* Amazon Bedrock, Amazon Bedrock (bedrock-runtime) and Claude Platform on AWS are listed separately. A developer on AWS can reach the memory tool by any of these routes, always through the Messages API and with any model.

*Google Cloud, two entries.* Claude Models on Google Cloud comes in an Anthropic managed form and a Google managed form. Who manages it makes no difference to the memory tool, which works through the Messages API with all models in both cases.

*Microsoft, one entry.* Microsoft Foundry gives the memory tool the same Messages API support for all models that the Claude API gives it.

One plus three plus two plus one makes seven. The feature's status is stable on each of them. When a ticket asks whether memory is available on one of these platforms, the answer is yes through the Messages API, and you do not need to look up the model to give it.